`wait_20261101`, the `type` of the Claude API's wait tool, identifies a client tool that is part of async tools and that has narrower property support than other tools. Among the optional tool definition properties it accepts `cache_control` alone, which sets a prompt-cache breakpoint at the definition. Adding `strict`, `defer_loading`, `allowed_callers`, `input_examples`, or `eager_input_streaming` to it makes the API return a 400 error.